Worried about fees, the developer of a ski resort concierge cut the reuse markers in her prompt down to one. The prompt holds lift-status tools that rarely change, resort policies, and a daily snow report.

On the Claude API those markers are prompt caching breakpoints, set with `cache_control`, and adding them does not raise the bill. Charges depend on the content actually written to the cache, read from it, or sent uncached, not on how many breakpoints a request contains. What extra breakpoints provide is control: sections of the prompt can be cached independently.

A request can define up to 4. She can place one after the tools, one after the policies and one after the snow report. When tomorrow's report replaces today's, the entries written at the earlier breakpoints still match, because everything before them is unchanged.